**`forecastOutputSchema`**

`forecastOutputSchema` declares what the `get_forecast` tool returns in the example Model Context Protocol (MCP) weather server for the TypeScript MCP SDK 2.0.0 or higher. The zod object holds numeric `latitude` and `longitude` values and a `periods` array ordered soonest first. Within a period, `temperature` is an integer and the other five fields are strings.

```typescript
const forecastOutputSchema = z.object({
  latitude: z.number().describe("Latitude the forecast is for"),
  longitude: z.number().describe("Longitude the forecast is for"),
  periods: z
    .array(
      z.object({
        name: z.string(),
        temperature: z.number().int(),
        temperature_unit: z.string(),
        wind_speed: z.string(),
        wind_direction: z.string(),
        detailed_forecast: z.string(),
      }),
    )
    .describe("The forecast periods, soonest first"),
});
```